**Checking whether an artifact folder was moved by its owner**

An artifact folder can be relocated by the person who owns it or by somebody else, and the Claude Compliance API distinguishes the two cases. In the results of `GET /v1/compliance/activities`, look at the `claude_artifact_folder_moved` activity and read `moved_by_owner`. A move made by a non-owner shows false in that field, while a move made by the folder's owner shows true.